**Which settings must be filled in?**

Tomasz, a junior DevOps engineer at a game studio, is writing his first lookup of the studio's plugin marketplaces (the places where Plugins live) and wonders what he has to supply before the block is complete.

The schema requires none of them. In the Anthropic Terraform provider (public beta), the `anthropic_beta_plugin_marketplaces` data source has five arguments, and every one is optional: `betas`, `max_items`, `organization_id`, `owner_type` and `source`. He can start with an empty block and add arguments when he wants to narrow the results:

```hcl
data "anthropic_beta_plugin_marketplaces" "everything" {}

data "anthropic_beta_plugin_marketplaces" "narrowed" {
  owner_type = "organization"
  source     = "github"
  max_items  = 10
}
```

One condition depends on his key: a key with no organization of its own must always pass `organization_id`. The results come back in the read-only `items` list.